"Standard and phenomenon context" is the fourth check in the science reference of Anthropic's `k12-lesson-plan-creation` skill. Claude notes whether the teacher has specified a topic, a state code or an NGSS (Next Generation Science Standards) Performance Expectation code such as `MS-LS2-3`, and whether an anchoring phenomenon or unit context was given. If not, Claude draws on the Learning Commons Knowledge Graph calls described in `learning-commons-kg.md` and flags any selections it made as suggested in Section 1 of the plan.